**Setting up an alert rule on our Compliance API Activity Feed. What string identifies an Anthropic employee viewing our data?**

Match on the activity type `anthropic_access`. Once Access Transparency, the feature that records human access by Anthropic personnel, is enabled for your organization, each view of your retained covered content by an Anthropic employee writes one such activity to the feed.

"Covered content" means prompt and response content sent through the Claude Messages API or Claude Code sessions, within the feature's eligibility limits and exclusions. The rule therefore fires for human views of that content only. Views of content outside the feature's coverage leave no Access Transparency record for it to match.